**Q: I'm new to Zoom development and the SDK names blur together. If I want my tool to live inside the Zoom client, that's the Zoom Apps SDK, right?**

Right. The choose-zoom-approach skill in the partner-built Zoom plugin, found in Anthropic's knowledge-work-plugins GitHub repository, maps building inside the Zoom client to the Zoom Apps SDK.

It separates three SDKs by what you are building:

- To embed Zoom meetings into your own app, use the Meeting SDK.
- To build a fully custom video experience, use the Video SDK.
- To build inside the Zoom client, use the Zoom Apps SDK.

So the Meeting SDK brings Zoom meetings into your app, while the Zoom Apps SDK is for work that sits within Zoom's client.